**Q: I read that Claude Code's `/doctor` can suggest ways to use less of my plan, but my run had nothing about that. What am I missing?**

The usage check in the `/doctor` setup checkup has three conditions:

- You're on a Pro, Max, Ultra, Team or Enterprise plan.
- You're running Claude Code v2.1.305 or later.
- Remote Control isn't connected, because `/doctor` leaves the check out while it is.

When those hold, the check covers the changes that `/usage` recommends to lower your plan usage, measured over the last 7 days. Claude proposes the changes that it can make itself. The rest it reports as advice, such as a command for you to run.